# How the plugin-dev Skills Are Organized

The Plugin Development Toolkit, named plugin-dev, is a plugin in Anthropic's claude-plugins-official repository that helps developers build Claude Code plugins. It provides seven skills, each consisting of a SKILL.md file with YAML frontmatter plus bundled resources. The skills load automatically when the user asks a relevant question about building plugins. The toolkit is released under the MIT License.

Every skill follows a principle called progressive disclosure, which divides its material into three levels that load at different times. The first level is metadata, which is always loaded and consists of a concise description with strong triggers. The second is the core SKILL.md, loaded when the skill is triggered, holding essential API reference of about 1,500-2,000 words. The third is references and examples, read as needed, with detailed guides, patterns and working code. According to the plugin's README, this arrangement keeps Claude Code's context focused while providing deep knowledge when needed.

The README's content totals show how much material sits at the two deeper levels: about 11,065 words across the 7 core SKILL.md files and about 10,000+ words of reference docs, along with 12+ working examples (hook scripts, MCP configs, plugin layouts, settings files) and 6 validation, testing and parsing scripts.

All seven skills are written to the same documentation standards. Descriptions are in the third person ("This skill should be used when..."), and they carry strong trigger phrases for reliable loading. The text uses the imperative/infinitive form throughout, is based on official Claude Code documentation, and takes a security-first approach.